**Browser control vs. desktop control in the TS SDK: what do I extend?**

The Anthropic TypeScript SDK has a separate toolset for each job, and you use either one by subclassing its abstract beta class. To drive a real browser, subclass `BetaAbstractBrowserToolset20260801`, which is the browser toolset. To drive a desktop, subclass `BetaAbstractComputerToolset20260801`, which is the computer toolset.

Two behaviors of the beta tool runner apply to both. If either toolset throws a `ToolError`, only the error's text blocks are sent to the model. Also, these runnable toolsets can't be added or removed mid-run with `addTools()` or `removeTools()`. Build a new runner, or change them with `setMessagesParams()` on a run with `thread: false`.